**Q: We use Claude Models on Google Cloud (Anthropic managed). A friend on Claude Platform turned off human review without adopting EFS. Can we copy that?**

No. On Claude Models on Google Cloud (Anthropic managed), the only way to turn off Anthropic Human Review is to use Enterprise Frontier Safeguards (EFS). The same restriction applies on Claude Platform on AWS.

The route your friend describes is Enterprise Data Controls, a beta on Claude Platform that turns review off on Anthropic-managed storage. For you, it means turning on EFS, which lets you bring your own storage and do your own review. An EFS workspace always has Anthropic Human Review off, and your own team, rather than Anthropic's, gets a Safety Case to review.